**Reference: the tools in the Plotly Cloud plugin for Claude**

*What the plugin is.* The Claude marketplace carries a plugin named Plotly Cloud (claude.com/marketplace/plugins/plotly-cloud). It is for building Plotly Dash apps, which are interactive data apps, and deploying them to Plotly Cloud while talking with Claude. The page has an "Add to Claude" link.

*What it is said to do.* The marketplace listing states that the plugin lets Claude "create, deploy, and manage interactive Dash data apps without leaving the chat."

*Its tools.* The plugin provides nine tools, listed alphabetically:

1. `authenticate`
2. `create_app`
3. `delete_app`
4. `get_app_logs`
5. `get_app_status`
6. `get_app_thumbnail`
7. `list_apps`
8. `publish_app`
9. `stop_app`

*Patterns in the names.* Eight of the nine names contain the word "app", and `authenticate` is the exception. Three begin with `get_app_` and end in `logs`, `status` or `thumbnail`. Four pair a verb with a single app: `create_app`, `publish_app`, `stop_app` and `delete_app`. Only `list_apps` uses the plural.

*How the names relate to the stated scope.* Judging by name alone, `create_app` matches the listing's word "create", and `publish_app` is the closest to "deploy". The tools named for listing, stopping and deleting apps, along with the three `get_app_` tools, fit under "manage". Stopping and deleting are separate tools.